**What the SDK provides and what the developer writes in an MCP client**

The real connection to an MCP server comes from the MCP Python SDK, while a more convenient way of using that connection comes from the developer's own code. In the Claude Academy course "Claude with Amazon Bedrock", the SDK-provided connection is called the Client Session, and the hand-written class that simplifies working with it is called the MCP Client. Both appear together in the project file `mcp_client.py`.